**Q: Does the December 2026 Anthropic/Andela connectors webinar cover setup and permissions?**

It was set to cover both. Connectors link Claude to tools like email, calendar, files and chat, and the webinar "Connectors: put Claude to work in the tools you use every day" (December 18, 2026) included a topic called "How to add a connector." Three things were planned under it: where to find connectors in Claude, how to add one, and how to choose what Claude can do on its own versus what needs the user's approval. That last item is the permissions question, deciding which actions Claude takes by itself and which ones wait for you to sign off.